**Seeing the permission policy result in a Managed Agents trace**

In a Claude Managed Agents session, a permission policy is evaluated for a tool use, and the OpenTelemetry trace records whether the result was `allow` or `ask`. That result is stored on the tool span in the attribute `anthropic.tool.evaluated_permission`. Search for it only on tool spans that the Claude API itself emits during Managed Agents sessions, since no other tool spans, including those from the Anthropic SDK, include it.